Mei works in a Google Cloud shop and has the `gcloud` tool on her laptop. Asked to adjust a finance agent's settings, she assumes she must first request an Anthropic API key from someone.

For Google Cloud (Anthropic managed), the Managed Agents Update Deployment endpoint (beta) is authenticated with a Google access token drawn from application default credentials. The token goes in an ordinary bearer header, and curl can fetch it inline through command substitution:

```bash
-H "Authorization: Bearer $(gcloud auth application-default print-access-token)"
```

The header name is the one the direct Claude API uses, but the value is different: the output of `gcloud auth application-default print-access-token` takes the place of `$ANTHROPIC_API_KEY`. Mei attaches this line to her POST request to `claude.googleapis.com`, whose path ends in `/invoke/v1/deployments/$DEPLOYMENT_ID`, naming the deployment (the configured agent instance) to update.